Developers who want to pull uncompressed PCM audio out of a Zoom Video SDK session on Windows can find C++ code for the job in Anthropic's knowledge-work-plugins repository on GitHub. It sits under partner-built/zoom-plugin, in the Zoom plugin's video-sdk skill, and is titled "Raw Audio Capture". For an official reference, that page points readers to the zoom/videosdk-windows-rawdata-sample repository and its `VSDK_getRawAudio` sample.